**What can cause a 404 on the Compliance API's Security posture results endpoint? I need a checklist.**

For `GET /v1/compliance/organizations/{organization_id}/security_posture`, start with the ID. A 404 follows when `organization_id` is not a UUID, matches no organization, or points to a deleted one. It also follows when the ID names the parent organization itself, an organization under a different parent, or one outside what a single-organization key covers.

Then check availability:

- The organization is not on Claude Enterprise, or Security posture is unavailable to it, as with a Claude Console organization.
- The Security posture page was turned off for the organization.
- Security posture is available, but this endpoint does not serve the organization.
- The availability check could not be made, in which case a later request can succeed.